A language-practice app built in Java sets the conversation's rules through a system message, wrapping its text block in the general block type used for user turns. On v3 of the Claude API's Java SDK that wrapped block is no longer what a system message holds.

System messages now have a separate content class, `SystemMessageParam.Content`, and `addSystemMessage` takes it. Its blocks are `TextBlockParam` objects, where v2 used `ContentBlockParam`. With `textBlock` as a `TextBlockParam` and `builder` as the request builder, the wrapper is dropped and the method name changes:

```java
// Before
builder.addSystemMessageOfBlockParams(List.of(ContentBlockParam.ofText(textBlock)));

// After
builder.addSystemMessageOfBlocks(List.of(textBlock));
```

The beta classes differ. A beta system message's blocks have the type `BetaSystemMessageParam.Content.SystemMessageContentBlock`, created with `ofText`, `ofToolAddition` or `ofToolRemoval`, so beta text still goes through a factory method.